In a system configured to propagate traces in a format such as B3, the Claude API can't read the trace context on requests from the `anthropic` SDK, which it needs in order to attach its SERVER spans under the SDK's OpenTelemetry spans (both in beta). The cause is that the SDK serializes trace context with your application's global propagator, whatever format that uses. You can keep B3 for your other services. Alongside it, add the W3C trace-context propagator.